`CLAUDE_CODE_DISABLE_ADVISOR_TOOL` set to `1` disables the advisor tool in Claude Code. The `/advisor` command becomes unavailable, and a configured `advisorModel` is ignored. The `--advisor` flag is handled differently: Claude Code continues to accept it but gives it no effect, which lets existing scripts that pass the flag run without errors.

```bash
export CLAUDE_CODE_DISABLE_ADVISOR_TOOL=1
claude
```